**Q: Did Anthropic ever write up how Rakuten uses Claude Fable 5? Who was interviewed?**

Yes. On July 20, 2026, Anthropic published a customer article titled "Working at the frontier: How Rakuten builds agents overnight with Claude Fable 5." It featured Yusuke Kaji, General Manager of AI for Business at Rakuten, who had been testing Claude models since September 2024. Kaji considered Claude Fable 5 a step change for long-running enterprise agents. When he tested it, the model ran on its own for far longer than its predecessors, checked its own work, and completed nuanced tasks overnight while he slept.